jsoncpp and curl are the two required libraries in the Zoom plugin's Meeting SDK Windows reference. Each is installed through vcpkg, the C++ package manager, with a triplet (the target label after the colon) matching the architecture: `x64-windows` for x64 builds and `x86-windows` for x86 builds. Setting a default triplet through an environment variable is optional.

```powershell
# For x64
.\vcpkg install jsoncpp:x64-windows
.\vcpkg install curl:x64-windows

# For x86
.\vcpkg install jsoncpp:x86-windows
.\vcpkg install curl:x86-windows

# Set default triplet (optional)
$env:VCPKG_DEFAULT_TRIPLET = "x64-windows"
```